**Picking a model for an agent that saves notes between sessions. Does the Claude memory tool limit my choice?**

It doesn't. The memory tool, which lets Claude create, read, update and delete files that persist between sessions, has the status "Available" for all models, and you reach it through the Messages API. That covers large and small models alike: `claude-opus-5-6`, `claude-sonnet-5-6` and `claude-haiku-5-5` all support it, as do earlier releases such as `claude-sonnet-4-6` and `claude-haiku-4-5-20251001`. Choose the model on the merits of your task, then enable the memory tool on your Messages API requests. Because the tool is client-side, your application still has to run the file operations that Claude requests under `/memories`.